**Evidence from the API, before and after**

Suspecting that some piece of code rewrites history is weaker than showing it. For a harness that loses reasoning on Opus 5.5 or another model with preserved thinking (where replayed `thinking` blocks must match the conversation behind them), the Claude API's response is the evidence: it demonstrates that a suspected edit really occurs, and later that the repair holds. Finding the edits, proving them this way and fixing them singly is the method of the `/claude-api preserved-thinking-migration` workflow.